**Rollout memo: three configuration items for CMEK on Claude Platform**

Customer-managed encryption keys (CMEK) put stored Claude Platform data under an organization's own key. Three owners have something to check during rollout.

**Workspace administrators: retention.** If any workspace uses zero data retention (ZDR), look at the attachment rule before planning around it. Only two kinds of workspace accept a key. One has **Standard data retention**, which is 30 days. The other uses Enterprise Frontier Safeguards, which is in beta.

**Application developers: user profiles.** The customer's key doesn't encrypt profile fields such as `name` and `metadata`. They are encrypted with Anthropic's key, and sensitive personal data shouldn't be stored in profile `metadata`. Review any code that writes to that field.

**Developer tooling owners: Claude Code behind a gateway.** A custom `ANTHROPIC_BASE_URL` means Claude Code connects through an LLM gateway or proxy. In that arrangement, Claude Code's operational telemetry is outside CMEK. An environment variable turns it off:

```bash
export DISABLE_TELEMETRY=1
```

The variable is `DISABLE_TELEMETRY` and the value is `1`.

These items are a starting point for the team's review. Anthropic's list of features that CMEK turns off or changes is not exhaustive, and it should be read together before the key is set up.